Two Premium seats on a Claude Team plan pool to $200 USD in monthly Claude API credits, and one more Standard seat brings the total to $220 USD. That difference matters for the linked Claude Console organization's usage tier on Claude Platform. Every organization linked to an eligible Max, Ultra, or Team plan is raised to at least Start, but only monthly credits above $200 USD lift the floor higher. The $220 USD organization moves up to at least the Build tier.